**Code review: request construction in a Rust document service**

These comments concern a service that calls the Claude API through the beta Rust SDK, the `anthropic` crate.

**Client per request.** The handler creates a fresh client for each call. Make one at startup and hand out clones. Unless the service needs to supply the key itself through `Client::new(key)`, choose `Client::from_env()`, the Rust counterpart of a zero-argument client.

**Struct literal.** The draft fills in the params with literal struct syntax, which the compiler rejects. Start from `MessageCreateParams::new("claude-opus-5-6", messages, 16000)`, passing model, messages and `max_tokens`, then chain setters. A setter is named after its optional field, as in `params.system("Be brief.")`. Where a type needs several required fields, use `builder()` followed by `build()`.

**Option values.** Several nullable fields receive an `Option` from configuration. Bring `anthropic::OptionExt` into scope and say what `None` should mean. With `.or_unset()`, a `None` drops the field from the request. With `.or_null()`, a `None` goes out as `null`, and that often clears a stored value. Here a missing config entry means "no preference", so `.or_unset()` is the right call.

**Manual base64.** Delete the encoding helper, because the SDK encodes images and PDFs itself. A PNG plus a question looks like this:

```rust
MessageParam::user([
    ImageBlockParam::from_bytes(bytes, Base64ImageSourceMediaType::Png).into(),
    ContentBlockParam::text("Describe this chart."),
])
```

The PDF path should call `DocumentBlockParam::from_pdf_bytes(bytes)` with the raw file contents.